Where does a developer set how a model reasons and how long each reply may run? The question comes up at a knitting-machine maker whose troubleshooting agent uses an added model on a self-hosted Claude Managed Agents server.

Three fields of the model's `models.settings` entry, which lives only in the settings file, shape what the server requests:

```yaml
models:
  settings:
    loom-model:
      fast_supported: false
      thinking: enabled
      thinking_budget: 8000
      max_tokens: 32000
```

`thinking` is the thinking mode, either `enabled` or `adaptive`. `thinking_budget` is a token count that the server sends with `thinking: enabled`. `max_tokens` is the value used for each model call, and it can't exceed the model's output limit. If `max_tokens` were omitted for an added ID such as `loom-model`, it would be `64000`; that default doesn't apply to a known model's ID followed by a hyphen and more text.